**We track cost basis per asset in Tres Finance. I figured our inventory rules could still filter on wallet as well. True?**

Not according to the TRES Finance plugin's `tres-erp-rule-suggestions` skill. In `by_asset` mode, inventory is tracked per asset across the entire organization, the primary condition for inventory rules is asset_class, and the skill states "No wallet conditions on inventory rules."

Wallet conditions belong to the other cost basis mode. In `by_wallet` mode, which also applies when `cost_basis_by_internal_account: True`, inventory is tracked per wallet and the wallet is the primary condition for inventory rules.